**Q: Once I have the ID of a Zoom Rooms location, what can I do directly on that location's own URL?**

The Zoom Rooms API supports three methods on `/rooms/locations/{locationId}`, relative to the base URL `https://api.zoom.us/v2`:

```http
GET /rooms/locations/{locationId}
PATCH /rooms/locations/{locationId}
DELETE /rooms/locations/{locationId}
```

A `GET` returns the Zoom Room location profile (operation ID `getZRLocationProfile`). A `PATCH` updates that profile (`updateZRLocationProfile`). A `DELETE` deletes the location (`deleteAZRLocation`). Other per-location tasks sit on longer paths that end in `/settings`, `/location` or `/tags`. The Zoom plugin's `rooms.md` inventory, in the rest-api skill of the anthropics/knowledge-work-plugins repository, files the three calls under Zoom Rooms Location.